**Onboarding checklist for a new administrator of self-hosted Claude Managed Agents**

Work through these items when a developer first asks for a Model Context Protocol (MCP) server, which gives agents tools for working in another system.

- [ ] **Confirm access.** An organization requests self-hosted Claude Managed Agents through its Anthropic account team.
- [ ] **Check that MCP fits.** It suits agents that should read or update data in a service the team uses, such as an issue tracker, and internal tools that only your network can reach.
- [ ] **Get the exact hostname.** Allowing `example.com` doesn't allow `tracker.example.com`, because an entry never extends to subdomains.
- [ ] **Ask what else runs on that host.** If there are other services, write the port into the entry. A portless entry lets anyone who can save an agent aim it at any port on the host.
- [ ] **Edit the settings file.** Look for an `mcp` section first and change that one if it exists.

  ```yaml
  mcp:
    allowed_hostnames:
      - tracker.example.com:443
  ```

- [ ] **Apply the change.** The host has to be allowed, and the change applied, before the agent is saved.
- [ ] **Hand back to the developer.** They add the MCP server's URL to the agent with the MCP connector and save it.
- [ ] **Check the scheme.** The URL must use HTTPS. The one exception is a host that is a loopback address.